While writing the click handler for a recruiting assistant that browses job boards, a developer assumes every click arrives as two numbers. Then Claude sends a click with no numbers in it, and the handler crashes.

In the browser use tool on the Claude API (`browser_toolset_20260801`), member tools that act on a location take a `target` object with one of two shapes. A `CoordinateTarget` has `type` `"coordinate"` and integer `x` and `y` in viewport pixels. A `RefTarget`, such as `{"type": "ref", "ref": "ref_2"}`, names an element that `read_page` or `find` returned. A member such as `left_click` accepts both, so the handler branches on `type`. This Python stub shows the check:

```python
def click(target):
    if target["type"] == "ref":
        return f"clicked {target['ref']}"
    return f"clicked at ({target['x']}, {target['y']})"
```

A real handler replaces the returned strings with browser automation that acts on the element or point.